**Question:** A tutorial told me to send `structured-outputs-2025-11-13`. Do I still have to?

**Answer:** Not on the Claude API with Claude Sonnet 4.5, Claude Opus 4.5, or Claude Haiku 4.5. That header dates from the beta of structured outputs, the feature that guarantees Claude's responses conform to a schema. The beta began on November 14, 2025, for Claude Sonnet 4.5 and Claude Opus 4.1, and `structured-outputs-2025-11-13` was how you enabled it.

On January 29, 2026, structured outputs left beta on the Claude API for the three 4.5 models above, with no beta header required. That release also moved the `output_format` parameter to `output_config.format`, and let existing beta users keep the header during a transition period. As of that date, the feature was still in beta on Amazon Bedrock and Microsoft Foundry.